A developer asked for help speeding up the Claude-powered chat on a ski-rental site and soon found herself reviewing sample questions and approving a scoring method. She now has a baseline number and wonders whether the speed work was dropped.

It was only paused. In the claude-api skill, building an eval (inputs, a runner and a grader) can be a sub-step of `/claude-api hillclimb`, `/claude-api cost-optimize`, `/claude-api latency-optimize` or `/claude-api migrate`. When one of those workflows triggered the eval, no onward command is suggested at the end, since she is already inside the right one.

One thing is finished first: the commit decision. She chooses among committing the eval (recommended), committing it with its `traces/` transcripts, or not committing a one-off. That choice is carried out, and work then returns to the calling workflow, which in her case is `/claude-api latency-optimize`.